**Three customer profiles: Claude Managed Agents at Notion, Rakuten and Asana**

Claude Managed Agents is Anthropic's suite of composable APIs for building production-grade agents and deploying them at scale. The customer does not have to handle secure sandboxing, authentication or tool execution, because the product takes care of them. It includes long-running sessions, which operate autonomously for hours and whose progress and outputs persist even through disconnections. It also includes multi-agent orchestration, in which agents spin up and direct other agents to parallelize complex work. Anthropic's September 28, 2026 post described three companies that use it.

**Notion.** Teams hand work to Claude from inside their Notion workspace. The uses differ by role: engineers ship code, while other employees produce websites and presentations. Dozens of tasks can run in parallel as the team works on the results together.

**Rakuten.** This company runs specialist agents across several functions, namely engineering, product, sales, marketing and finance. Anthropic reports that each agent was deployed within a week.

**Asana.** The company built AI Teammates, which are agents that work alongside people in Asana projects. They take on tasks and draft deliverables. By Anthropic's account, Managed Agents allowed the Asana team to add advanced features faster than it could have otherwise.

The profiles show the product in different settings. Notion's agents take work inside a shared workspace, Asana's join people in projects, and Rakuten's specialize by business function.